**Q: My university address never gets the Claude Console login email. I checked spam already. Is there anything left that I can't fix myself?**

Possibly. People with .edu, business, or government email addresses may need to contact their IT department to adjust email security settings before the Claude Console login email gets through. Before you write to IT, finish the checks that are open to you: look at your server's quarantined emails, whitelist @mail.anthropic.com in your email settings, and try logging in again after a few minutes. When you contact IT, it helps to tell them that the message comes from @mail.anthropic.com and has the subject line "Secure link to log in to Claude Console."